**Q: What company data does Claude go and research for a strip profile made with the Investment Banking plugin's `/one-pager` command?**

The command, found in Anthropic's anthropics/financial-services repository, names six areas for the one-page company profile:

- The company overview, meaning headquarters, founding, employees and leadership.
- The business description and positioning.
- Key financials, which are revenue, EBITDA, margins and growth.
- Valuation metrics, which are market cap, enterprise value (EV) and multiples.
- Recent developments and news.
- Top shareholders, an item that applies to public companies.

This research takes place in the workflow's third step, where the `strip-profile` skill is used, after Claude has clarified requirements and before it creates the slide.